An in-house lawyer at a furniture manufacturer has two letters to prepare: a small overdue invoice from a one-time buyer, and a notice telling a reseller to stop using the company's logo. She wants to know which will get the longer round of questions.

The `/demand-intake` skill in the litigation-legal plugin of Anthropic's claude-for-legal repository always asks eight core questions. It adds a strategic block if any one of four conditions holds:

- the demand type is `cease-desist`, `breach-cure`, `employment-separation` or `preservation`;
- the desired outcome's dollar value is at or above the medium-severity band in the risk calibration of the practice CLAUDE.md file;
- the counterparty is a customer, competitor or frequent adversary according to that file's landscape;
- the user ran the skill with `--full`.

Her logo letter qualifies by type. The invoice qualifies if the amount, the buyer's status as a customer, or `--full` triggers it.